**What does "thinking" actually mean on Claude Platform, and is it worth caring about?**

Thinking is the Claude Platform feature that lets Claude work a problem through before giving its answer, much as a person scribbles on scratch paper first. You don't have to pick an amount for each call: Claude judges how much thinking a given request needs, and it keeps that working separate from the answer it returns.

Whether it matters depends on your workload. The biggest gains show up on tasks made of several steps. Debugging, analysis, and agent work are the typical cases. If your app asks Claude to trace a bug or carry out a chain of agent actions, thinking is the feature that helps most there.